The relay's operators at a construction-estimating firm report that the bid-summary agent presents a credential they never issued. Its developer had added the relay's token as `ANTHROPIC_AUTH_TOKEN` on a Kubernetes install of self-hosted Claude Managed Agents, with the default provider and `ANTHROPIC_BASE_URL` pointing at the relay.

The old Claude API key was left in place. When `ANTHROPIC_API_KEY` and `ANTHROPIC_AUTH_TOKEN` are both present under the default provider, the server sends the gateway the key, not the token. The fix is to delete `ANTHROPIC_API_KEY`, and the deletion belongs in the same change that introduces the token.

Where the key lives depends on the install. On Kubernetes, it's in the `cma-server-upstream` Secret, which goes by a different name if the server values file sets `earlierNames: true`. On Docker Compose, it's in `.env`.